**Q: If I skip the `tools` line in a Claude Code plugin agent, it can use every tool. Have I got that right?**

Yes. According to the agent-development skill in Anthropic's plugin-dev toolkit, `tools` is an optional frontmatter field, and an agent without it has access to all tools. When present, the field is an array of tool names that restricts the agent to those tools:

```yaml
tools: ["Read", "Write", "Grep", "Bash"]
```

Although full access is the default, the skill's stated best practice is to limit tools to the minimum the agent needs, following the principle of least privilege. That means listing only the tools the agent's job requires.